**Q: I'm building a roster for my Zoom Video SDK web app, and I assume the "someone joined" event hands me one participant at a time. Is that right?**

No, the payload is an array. The Zoom Video SDK for Web has three participant events, and each one delivers `Participant[]`, a list of objects describing session participants. `user-added` fires when one or more participants join the session, `user-removed` fires when one or more leave, and `user-updated` fires when participant properties such as name, mute or video change. A roster handler should therefore go through the whole array.

The partner-built Zoom plugin for Claude lists the signatures in its events reference:

```typescript
client.on('user-added', (payload: Participant[]) => {});
client.on('user-removed', (payload: Participant[]) => {});
client.on('user-updated', (payload: Participant[]) => {});
```